# Decision guide: completion or elicitation in MCP

Two methods in the Model Context Protocol (MCP) 2026-07-28 schema deal with filling in values, and they run in opposite directions.

**Choose `completion/complete` when the client wants suggestions from the server.** The request names its target in `ref`, which is either a `PromptReference` or a `ResourceTemplateReference`. For a resource or a resource template definition, send the latter, with the required `type: "ref/resource"` and a required `uri` string that holds the resource's URI or URI template. The server answers with a `CompleteResult`. That object must contain a `resultType` string and a `completion` object shaped as `{ values: string[]; total?: number; hasMore?: boolean }`. It may also contain `_meta` (a `ResultMetaObject`) and additional keys.

**Choose `elicitation/create` when the server needs more information from the user.** The server issues an `ElicitRequest`, which reaches the user via the client. Its `params` are `ElicitRequestParams`, meaning either `ElicitRequestFormParams` or `ElicitRequestURLParams`. A server that needs a GitHub username could use form mode:

```json
{"method": "elicitation/create", "params": {"mode": "form", "message": "Please provide your GitHub username", "requestedSchema": {"type": "object", "properties": {"name": {"type": "string", "title": "GitHub Username", "description": "Your GitHub username"}}, "required": ["name"]}}}
```

Here the client produces the answer, an `ElicitResult`. Its `action` member is required. Its `content` object is optional, and each value inside may be a string, a number, a boolean or an array of strings.

| | `completion/complete` | `elicitation/create` |
|---|---|---|
| Request comes from | Client | Server |
| Purpose | Completion options | Additional information from the user |
| Result type | `CompleteResult` | `ElicitResult` |
| Result comes from | Server | Client |
| Required result members | `resultType`, `completion` | `action` |